**Q: One of our team leads changed departments. Can I point her smart reports access at the new team, or do I have to start over? Will she lose her old reports?**

You can edit her access in place. In Claude Enterprise, go to **Analytics > Smart reports**, click **Manage access**, and change the selections on her row. Her scope, meaning the groups, departments, or cost centers she can report on, is replaced by the new selection. Keep any old values selected if she should still cover them. Reports she already ran stay available to her after the change. The **Manage access** button appears only for Owners, Primary Owners, and custom roles that hold both the **Analytics** and **Identity & Access** permissions.